**Source type of groups made with `POST /v1/organizations/rbac_groups`**

`POST /v1/organizations/rbac_groups`, the Create RBAC Group endpoint of the Claude API, produces groups whose source type is `"direct"`. The source type is the `source_type` field of the returned `RBACGroup` object, and it records how the group was created. The endpoint is part of the RBAC Groups API, which only Claude Enterprise organizations can use.

```json
{
  "source_type": "direct"
}
```